A volunteer who handles publicity for a community theater is clearing out his work on a design site that is about to shut down. Some of what he owns there can't be transferred to the new location, and he doesn't want to lose it.

The site is the standalone Claude Design site at claude.ai/design. Claude Design has moved into Claude, and the usual route for a project is the Move to Claude option. For anything that can't be moved, Anthropic's December 1, 2026 changelog entry gives one instruction: its owner downloads it as a ZIP before December 14, 2026, the day the site closes. The volunteer downloads the items he owns, and the owners of any other items download theirs. A project's ZIP holds the project's files, and chats and comments aren't included.